While prototyping a recipe-planning agent, a developer ran a self-hosted Claude Managed Agents server with in-memory storage and never picked an API key. She now wants to move the data to PostgreSQL and wonders whether she can carry on that way.

The rule depends on `store.backend`, the setting that selects where the server keeps data. With `memory` and no key set, the server generates a key, saves it in a file, and logs the file's path. That is why the prototype worked.

With `store.backend: postgres`, the server API key, `server.api_key`, is required and has no default. The one exception is when `auth.refuse_server_api_key` is `true`. Credentials never go in the settings file, so she supplies the key through the environment variable `CMA_SERVER__API_KEY`.